**The breakouts in Anthropic's Agent SDK workshop**

The breakouts are the `02-breakouts` part of the `anthropics/agent-sdk-workshop` repository. Each participant picks a use case and builds an agent for it out of pre-built components, which come in two kinds: tools and sub-agents. The participant decides which components to combine and how to instruct the resulting agent. No code writing is involved. The work consists of selecting components, writing a lot of prompts and iterating quickly on the result.